# Self-test: who gets which change in Claude Code 2.1.347?

Several changes in Claude Code 2.1.347 (December 14, 2026) depended on plan, platform or app. Decide whether each statement is true, then read the answer.

**1. `/eval-builder` was added for everyone.**
False. It was released in beta on paid Claude plans. Its job is to run `/code-review` against your past pull requests so you can judge whether editing `REVIEW.md` helps.

**2. An Owner on a Team plan can keep members from starting Claude Code on the web sessions in personal cloud environments.**
True. Team and Enterprise plans received an Owner setting that turns personal environments off, leaving only those shared with the organization for new sessions.

**3. Files that Claude saves from connectors and the web became readable only by you on Windows.**
False. That restriction came to macOS and Linux. Windows, like macOS, began marking such files as downloaded. Both changes apply when you're signed in to Claude.

**4. `claudeCode.transcriptWidth` is a terminal setting.**
False. It belongs to the VS Code extension's new look and accepts narrow, medium or wide. VS Code also gained a "Show older messages" button for reopened compacted sessions and very long ones.

**5. Running `/logout` on one computer can sign you out of an MCP server on another.**
True for some servers. `/logout` and `claude auth logout` began asking MCP servers to revoke recently used logins where possible, and a new warning lists any logins that could not be revoked.